Telling the model that a mode is active, making it work thoroughly, letting it call tools and giving it a shell are four jobs, each handled by an existing Claude API feature. Reminders travel as mid-conversation system messages, where the model and platform support them. Thoroughness draws on an accepted effort level:

```python
output_config={"effort": EFFORT},
```

`EFFORT` is `"xhigh"`. Tool definitions, calls and results come from tool use, and shell commands go through the Anthropic-defined bash tool, executed locally and unsandboxed. Combined, they form the Python orchestration mode example.